**Key-source tagging in MCP App supersession elections**

Key-source tagging records whether an MCP App widget's election key came from the server or from the client. Claude's supersession pattern, where older widget copies disable themselves over a `BroadcastChannel`, needs the tag once a widget falls back to `Date.now()` while waiting for its server key. The widget must refuse to compare a client value with a server value. A server `createdAt` from a tool call made hours ago is always smaller than a fresh client timestamp, so the comparison would wrongly mark the instance that fell back as live.